**Decision guide: how much context setup does a task need?**

An AI model attends only to what is in its context window, a workspace of fixed size. Claude Academy's AI Capabilities and Limitations course calls this property Working Memory, and the questions below apply its guidance to a task you are about to hand over.

**Does good output depend on something only you know?** If it rests on your style guide, an earlier piece of strong work, or limits particular to your role or audience, provide that material at the start. Doing so can turn a mediocre draft into a useful one. If nothing of the kind applies, the task may work fine from a cold start, meaning a bare request.

**Will you repeat the task?** Set up standing context, such as a project, saved instructions or uploaded reference docs, so that you stop re-explaining yourself. Some tasks are only worth running once this is in place.

**Does the material fit comfortably, in a current session, with relevant context supplied?** Then you are in the capability zone for working memory and can proceed.

**Is the work long?** Three strategies use the window as leverage:
- Front-load important material by placing it first.
- Chunk long work into smaller pieces.
- Re-supply critical context by stating it again.

**Are you still running into the limit?** Check which product features your tool has. Memory features, compaction, projects or workspaces, larger context windows and multi-agent workflows all exist to push the window's hard edge, which the course calls a cliff, further out.